**Q: Checklist for trimming Claude API input to improve latency? Brief, please.**

Four items. Delete the parts of the prompt the task doesn't use. Audit instructions, skills and tool descriptions written for older models with the `prompt-audit` subcommand of the `claude-api` skill, and time the result, because it can lengthen an under-described tool. Send images at the resolution the task needs. In long conversations, use context editing, which clears older content on the server; each clear restarts the prompt cache at that point, and recall needs checking. None of these is an automatic win, since trimming can add a call or tokens somewhere else. Run an eval on your workload and keep what holds up.